The endpoint health area on the Inference hooks settings page (Claude Enterprise only) reports on the AI security server that returns your allow or deny verdicts. **Endpoint status** reads Healthy, Tripped, Not enforcing, or, before an endpoint is saved, Not configured. **Failures per minute** averages webhook failures over the last 2 minutes. **Block rate** gives denials as a share of the server's verdicts and appears while the rollout percentage is below 100. **Circuit breaker tripped** shows when the breaker that stops enforcement last tripped, if it has. **Recent errors** lists failures.